An IT technician, Darnell, inherits a settings file exported from a Windows utility. He wants Claude Code to change one value in it, but the attempt stops with `File starts with the UTF-16LE byte-order mark (FF FE) but has an odd number of bytes`.

The message describes a mismatch. The file's opening bytes, `FF FE`, mark it as UTF-16LE text, yet its total byte count is odd. Claude Code is flagging the length of the file, not the value Darnell wants to change, so that is the problem to solve.

The fix is to ask Claude to correct the file's length with a shell command. Darnell writes, "Use a shell command to fix the length of this file." This remedy is the same in the Claude Code CLI, the Desktop app and cloud sessions, because all three wrap the same CLI.